Waiting for a session to start can clear a 404 from the Claude Compliance API for a remote (cloud) session, because a `pending` remote session returns 404 up to the moment it starts. No such wait exists for sessions on users' machines, which never pass through a `pending` provisioning state. That is why the `Local session not found.` response is never transient.